Ample Computer, a hosting plugin in the Claude marketplace, lets Claude create databases and connect them to the user's app. Its listing names four kinds: Postgres, MySQL, Redis and MongoDB. The plugin's database tools are these four:

```
ample_database_create
ample_database_delete
ample_database_get
ample_database_list
```